A platform lead, Dmitri, is estimating the work to put his team's CI/CD pipelines behind an MCP server. Clients will name the jobs, the pipeline system uses its own run numbers, and he needs to know what linking them involves.

The Model Context Protocol proposal SEP-1686 (created 2025-10-20), in which clients generate task IDs, lists three requirements for a server that maps those IDs to internal identifiers:

- persistent storage for the mapping, typically a simple key-value store;
- keeping the mapping for the task's keepAlive duration, which governs how long the result is retained;
- handling lookups for task status and result retrieval.

The proposal considers this typically minor next to the overall integration, since Dmitri can reuse a database or key-value store his server likely already has. SEP-1686 is a historical record of the experimental tasks feature in the `2025-11-25` specification.